A student on Claude's Free plan made a flashcard artifact in a chat and wants to send it to her study group. She sees a "Publish" button where she expected sharing options.

Hers is a legacy artifact, one made in a chat. Legacy artifacts show "Publish" on Free, Pro, Max, and Ultra plans, or "Share & copy link" on Team and Enterprise plans, instead of the usual "Share" options. She opens the artifact, clicks "Publish," copies the public link, and sends it. Publishing also adds it to Artifacts (claude.ai/artifacts), so she can find it again outside the original chat.

On Team and Enterprise plans, the steps are "Share," then "Share & copy link." That link opens only for users in the organization, and viewers also get access to the chat's attachments and files.